Half a second separated two runs of the same team expense analysis with `claude-sonnet-4-6`: 35.38 seconds against 34.88 seconds, or 1.4%. The comparison table also counted 4 API calls on both sides. Token use was where the runs differed, at 110,473 versus 15,919. The slower, token-heavy run used traditional tool calling. The other had Claude write code that invoked the tools in the code execution environment, which the Claude API calls Programmatic Tool Calling (PTC). The Claude Cookbook published these numbers on November 24, 2025.